**`state/ledger.jsonl` in openshell-policy**

`state/ledger.jsonl` is the ledger of the openshell-policy reference (anthropics/claude-quickstarts). It holds decisions, grants, promotions, shrinks and dispatches, along with proof results and policy digests. For audit, it joins to the OCSF records of NVIDIA OpenShell sandbox traffic and to Claude Managed Agents session transcripts by session id. The id is available from sandbox labels, from the `unmapped.managed_agents_session_id` field and from the ledger itself. Joining at the level of a single tool call is not yet possible.